Anthropic, the company that makes Claude, states its mission as creating AI systems that are reliable, interpretable, and steerable. User safety is described by Anthropic as core to that mission. In practice this commitment shows up in the safety features Anthropic has introduced for people who interact with Claude, such as detection models and safety filters, which work alongside the safety efforts Anthropic applies to its models.